To learn how a tool call was evaluated in Claude Managed Agents (beta), read `evaluated_permission` on the call event (`evaluatedPermission` in Java and PHP, `EvaluatedPermission` in C# and Go), along with `evaluation`, which is usually present. Which event to inspect depends on the tool. Bash, file operations and other prebuilt agent tools produce `agent.tool_use`, with output in `agent.tool_result`. An MCP server tool produces `agent.mcp_tool_use`, and its output arrives in `agent.mcp_tool_result`.